Whether server authors and client authors are adequately served by today's tool annotations in the Model Context Protocol (MCP) is a question assigned to the Tool Annotations Interest Group. As of the group's charter on 2026-04-20, there were four annotations to assess: `destructiveHint`, `idempotentHint`, `openWorldHint` and `readOnlyHint`. The charter calls this in-scope activity "evaluation of existing annotations".